`microsoft-ads-audit` is one of the skills in Microsoft Ads Skills by PaidSync.ai, a plugin in the Claude marketplace. It audits a Microsoft Advertising (Bing Ads) account end to end. Conversion tracking is examined first. After that, the audit moves on to areas that include campaign structure, bid strategy measured against conversion volume, budgets and lost impression share.